A tester at a clothing retailer draws up cases that could go wrong in a cart: a shirt added with no size chosen, an oversized quantity, two changes arriving in the same session at once. She wants to find the code that governs them in the shopping agent from Anthropic's repository anthropics/commerce-agents.

That code is `gates.py` in the `shopping_agent` package. It holds four checks: cart provenance, the options hold, quantity caps and the per-session write lock.

The options hold concerns product families, which are records with `options` and `variants`. A family is added to the cart as one of its variants, so the shirt goes in as a specific version. Quantity caps relate to her second case and the per-session write lock to her third. Cart caps are also among the settings held by `ShoppingAgentConfig` in `config.py`.